**An install that succeeds but leaves the plugin disabled**

A missing git tag doesn't fail the install when a Claude Code marketplace references the dependency by a relative path, such as `./plugins/secrets-vault`. With no tag matching the version constraint, Claude Code installs whatever copy the marketplace currently holds and defers the constraint check to plugin load time. Should that copy fall outside the range, the plugin that declared the dependency remains disabled. Running `claude plugin list` reveals the mismatch with a message such as:

```text
Requires "secrets-vault@your-marketplace" ~2.1.0, installed 3.0.0
```